Two plus one makes three, the most tunnel clients (pods and hosts) that all installs of an MCP tunnel in Claude Enterprise should total. The two come from a default Helm install, and the one is the second install that carries a new certificate option. A tunnel that already runs three has no room, so first lower one install's count and apply the change. The count in both cases is the Helm value `gateway.replicaCount`, set to `1` beside a single default install.